**In Claude Tag's `sources`, are `slack_default` and `default` two names for the same thing? And what do the channel and workspace types point to?**

They are different. A `BetaClaudeTagSettingSource` in the Claude API's beta Claude Tag responses names the settings level that a value comes from, and its `type` says which level:

- `"slack_default"`: the organization's Slack defaults, which have no identifier.
- `"default"`: no settings level sets a value, and the built-in default applies.
- `"slack_channel"`: the addressed channel itself, with a `slack_channel_id` that starts with `slch_`.
- `"slack_workspace"`: one of the organization's Slack workspaces, with a `slack_workspace_id` that starts with `slws_`.

So `slack_default` traces back to your organization's defaults, while `default` means nothing was set anywhere. Two further types, `slack_parent_channel` and `slack_grid_channel`, cover parent and Grid-shared channels.